**Q: I'd like a cloud Claude Code task to run just once, and another on my own cron schedule. Is either possible from the web interface?**

Both are. Claude Code 2.1.334 added two options to the frequency menu in the New scheduled task dialog of Claude Code on the web: One-time and Custom. With them, a cloud Claude Code task can run once or on a cron schedule. For your two cases, create each task in the New scheduled task dialog, open the frequency menu, and choose One-time for the single run and Custom for the cron schedule.